Artifacts that Claude creates can be shared with other members of the user's organization. An interactive artifact, such as the portfolio dashboard produced at the end of Claude Academy's portfolio performance review workflow, lets stakeholders explore the data themselves. Because they can look through it interactively, the user does not need to prepare multiple static reports for them.